**Reading a memory store from the shell on Amazon Bedrock**

Five shell variables are used by a curl call that reads a Managed Agents memory store (a named container holding agent memories) on Amazon Bedrock: `$AWS_REGION`, `$MEMORY_STORE_ID`, `$AWS_ACCESS_KEY_ID`, `$AWS_SECRET_ACCESS_KEY` and `$AWS_SESSION_TOKEN`. With those set, the command below sends a SigV4-signed GET request to the beta endpoint named Retrieve a Memory Store.

```bash
curl https://bedrock.$AWS_REGION.amazonaws.com/anthropic/v1/memory_stores/$MEMORY_STORE_ID \
    -H 'anthropic-version: 2026-10-21' \
    -H 'anthropic-beta: managed-agents-2026-04-01' \
    --aws-sigv4 "aws:amz:$AWS_REGION:bedrock" \
    --user "$AWS_ACCESS_KEY_ID:$AWS_SECRET_ACCESS_KEY" \
    -H "x-amz-security-token: $AWS_SESSION_TOKEN"
```